**Messages API vs. Managed Agents: can both answer without reasoning first?**

Only the Claude Messages API can, and only on select models. On `/v1/messages`, set `thinking.type` to the value the model accepts, for example on Claude Haiku 5.5 at `high` effort or lower (Python SDK argument):

```python
thinking={"type": "disabled"}
```

Claude Managed Agents has no equivalent, because thinking is always on there. To get faster or cheaper responses from a managed agent, lower the effort on the agent's model. If you are porting a Messages API workload that ran with thinking off, effort is the control to use in Managed Agents.